A training lead at a manufacturer has packed several equipment manuals into one skill, about 800 KB of text spread over a few files. She asks the administrator of their third-party Claude Desktop deployment whether the app's scan of skills can take that much.

It can, under certain conditions. For third-party deployments, Claude Desktop v18.35363.2 (2026-12-04) changed skill scanning to accept just under 1 MB of text, in one file or several, when the model list has Claude Opus 5.5 or Claude Sonnet 5.5. The administrator should check two things in the model list. First, the change doesn't apply if that model's entry sets `supports1m` to `false`. Second, if the company lists Claude Opus 5.5 or Claude Sonnet 5.5 under another name, the entry needs `behavesAs`.